# Decision guide: `view=full` or `view=basic` for Claude API memories

The beta memory endpoints of the Claude API accept an optional query parameter called `view`, of type `BetaManagedAgentsMemoryView`. It determines whether a `memory` or `memory_version` in the response carries its `content`. A memory is a text document stored at a path in a memory store.

Start from the defaults, which depend on the operation:

| Operation | Default `view` |
|---|---|
| Retrieve | `full` |
| List | `basic` |
| Create | `basic` |
| Update | `basic` |

**You want the text of one memory.** Call Retrieve a Memory and omit `view`. The default already returns the content.

**You only want to know whether a memory changed.** Choose `basic`. The `content` field comes back as `null`, but `content_size_bytes` and `content_sha256` are populated under either view. Comparing them with values you recorded earlier reveals a change without transferring the text. On a retrieve call you have to request `view=basic` yourself, because it is not the default there.

**You want an inventory of many memories.** A list operation with its default of `basic` gives you the entries without their text, and each memory still has its size and hash.

**You want the text of many memories at once.** Pass `view=full` to the list operation and plan for a cap: with `full`, a page contains 20 items at most.

**You want the content included in the response to a write.** Add `view=full` to the create or update call, since both omit the content otherwise.